`tool_result` (TypeScript: `toolResult`) is a method on the browser toolset class, which is in beta in the Claude API's Python and TypeScript SDKs. It answers a member call, meaning a call that Claude makes to one of the browser use tool's actions such as `navigate` or `screenshot`. This method lets the toolset work without the SDK's tool runner. You call `client.beta.messages.create` in a loop of your own, list the toolset in `tools`, and hand a call to the method. In this Python line, `browser` is the toolset instance and `call` is a `tool_use` block:

```python
result = browser.tool_result(call)
```